**Q: Our custom HTTP handler logs request bodies from the Anthropic C# SDK. I assumed the SDK always escapes accented characters as `\uXXXX`, but I'm seeing raw ones. Is that a bug?**

It was a deliberate change. Version 13.10.0 (2026-11-17) stopped escaping `+`, `<`, `>`, `&`, `'`, backticks and most non-ASCII text as `\uXXXX` in request bodies, to allocate less memory for large image and PDF requests. The JSON means the same, but custom HTTP handlers now see non-ASCII UTF-8 bytes.

The raw JSON text that models and unions keep, returned by `GetRawText()`, changed in the same way, while `ToString()` did not. Bodies that the SDK rewrites stayed escaped in that release: requests through `AnthropicVertexClient` and `AnthropicBedrockClient`, and some through `AnthropicBedrockMantleClient` and `BetaRefusalFallbackHandler`.